An administrator at a landscaping company asks the developer a direct question: now that the old deployment behind Claude's job-scheduling tools is going away, should its certificate authority (CA) be revoked too?

It depends on who else uses that CA. In a certificate option change on an MCP tunnel in Claude Enterprise, an Owner (Owner or Primary Owner) revokes the first install's CA as part of removing that install, but only if nothing else uses it. Revoking a CA that is in use makes requests fail.

The developer runs the removal with the first install's own install name and directory, not the second install's. The same rules hold at either point in the change: when the first install is removed early, and when it is removed after the second install passes the setup page's tool call test.